Everything went smoothly for Owen, a developer at a retailer with Enterprise seats: Claude Code installed, and his login succeeded. Then every single request came back with a 403 error and "model not available".

The installation is not the problem. This pattern means that Owen's account exists but has no access to the model Claude Code is requesting. What to check depends on how the account reaches Claude:

- With an Enterprise seat, as Owen has, confirm that the seat is active in the organization's admin settings.
- On Bedrock or Vertex, confirm that the specific Claude model is enabled in that region or project.

While the seat question is being looked into, Owen has a quick workaround. He runs this command in Claude Code and selects a model he knows he has access to:

```
/model
```